Tomasz joined a logistics company last week and wants Claude to pull figures from several files into one shipping summary without being walked through each step. His work account in Claude Desktop gives him no way to start that kind of task. What he needs is Claude Cowork, which lets Claude carry out a multi-step job from a described outcome. To learn why it's missing, he opens **Settings > Cowork** in Claude Desktop. If that screen reads "Cowork isn't enabled for your organization", the company has switched Cowork off, and that hides the **Chat** and **Cowork** options in the message box. The fix is to ask an admin of his organization to turn Cowork on.